On a support team, the lead has been told that colleagues use Anthropic's privacy-legal plugin from the claude-for-legal repository, and he wonders when he is supposed to go through its setup. The answer lies in the description of the cold-start-interview skill, the setup interview that writes the plugin's practice profile, CLAUDE.md. The skill is meant for the first run of the plugin. It also applies when CLAUDE.md is missing, or when the file still has unfilled placeholders. A user can ask for it in plain words, such as "set up the privacy plugin", "onboard me" or "configure privacy". Later on, the same skill covers two further cases: re-running the interview, and re-checking which integrations are available. Since he has never run the plugin, his case is the first one, and typing "onboard me" is among the listed requests.